**New to this: my agent on the Claude Messages API only narrates what it's doing once in a while. Is there a parameter that turns up the frequency?**

Use the system prompt. Progress updates, the brief notes Claude writes between tool calls for whoever is watching, come more often when you state the moments you want them, for example before the first tool call and at the end. The beta setting `thinking.display: "updates"` is what makes their text visible. The relevant Python arguments to `client.beta.messages.create` look like this:

```python
model="claude-opus-5-5",
thinking={"type": "adaptive", "display": "updates"},
betas=["thinking-display-updates-2026-08-18"],
system="Before each tool call, say what you found and what comes next.",
```

Even with that instruction, Claude Opus 5.5 can skip an update or put a short remark in a text block, so handle both cases.